Where do the screenshots go when Claude operates a desktop through the Claude API? They are taken and stored in your own environment, along with any files, and not by Anthropic. This follows from the client-side design of the computer use tool, in which your application executes every call. For zero data retention (ZDR), the tool is listed as eligible, with the condition that Covered Models are subject to restrictions.